**High list prices, but reports of shorter runs**

A Claude tier projects as too expensive, yet measurements or practitioner reports suggest it finishes this kind of workload with few enough tokens to close the gap. Such a tier stays in the model × effort grid. More capable tiers do use fewer tokens per task, though existing readings are single draws that vary with regime and model pair, so they supply no magnitude. Removal to the above-grid extension needs both a failed projection and an absence of such evidence, which the cost-plausibility screen calls overdetermined evidence.